**Claude 2 has no Opus, Sonnet or Haiku in its name. Which family replaces it?**

*Total newcomer. An old script I was given names `claude-2.1`, with `claude-2.0` in a comment. Current model IDs look nothing like that, so I can't guess the equivalent.*

Anthropic's recommended replacement for both is an Opus model: `claude-opus-4-8` (Claude Opus 4.8).

Neither old ID works on the Claude API or other Anthropic-operated platforms. Claude 2 (`claude-2.0`) and Claude 2.1 (`claude-2.1`) were deprecated together on January 21, 2025 and retired together on July 21, 2025. Retired means that the model is no longer available and requests to it fail. Put `claude-opus-4-8` in the script, then test it on your own tasks to measure how the replacement performs.